Two jobs land on a librarian's desk. One is to confirm opening hours and entry fees for dozens of archives against their official sites. The other is to identify a single obscure pamphlet from a vague description.

The first suits the orchestrator pattern in Managed Agents (beta `managed-agents-2026-04-01`), where a frontier model plans and cheap workers read in parallel. It is a coverage question: many facts, each verified against an authoritative source. The reading is mandatory, so what matters is the rate at which it bills and whether it happens in parallel. The Claude Cookbook notebook on the pattern verifies twenty national-park facts this way, defaulting to `claude-fable-5-1` as orchestrator and `claude-sonnet-5-5` as worker.

The pamphlet is a discovery question, one answer hidden in a big search space, in the style of benchmarks like BrowseComp. Those reward a frontier model's search intuition more, and the gap narrows.